**Q: Plugin customizer, project management tool detection: which queries?**

Anthropic's cowork-plugin-customizer skill, in the knowledge-work-plugins repository, gives two queries for this in its `search-strategies.md` reference file:

- "Asana" OR "Jira" OR "Linear" OR "Monday"
- "sprint" AND "tickets"

The first query joins four product names with OR. The second joins two work terms with AND. Beyond the queries, the reference suggests looking for task links and project board mentions. These patterns serve to identify which project management tool an organization uses while a plugin is being customized for it.